The network lead at a software firm has set up a VPC endpoint for Amazon Bedrock and wants the Claude apps gateway's inference traffic to use that address. The gateway's configuration so far names only a region.

A `bedrock` upstream, the `gateway.yaml` entry that sends inference through Amazon Bedrock, accepts an optional `base_url`. It overrides the bedrock-runtime endpoint and is meant for FIPS or VPC-endpoint deployments. This example uses the FIPS endpoint in `us-east-1`:

```yaml
upstreams:
  - provider: bedrock
    region: us-east-1
    auth: {}
    base_url: https://bedrock-runtime-fips.us-east-1.amazonaws.com
```

For her deployment, she puts the VPC endpoint's URL in `base_url` instead. The gateway reads `gateway.yaml` once, at startup, so the new endpoint takes effect after a restart.